A user types a question just as a background job finishes, and the application wants to send both in a continue request on a message thread in the Claude Messages API. The thread contains the async tool call, so the job's late result (a `tool_result` that follows the call's earlier result) belongs in the request's first message, before the user's text. With the text first, the API can reject the request with the 400 error ``unexpected `tool_use_id` found in `tool_result` blocks``.